# Workload Identity Federation for the Claude API: the basic model

Software that calls the Claude API has to prove who it is. Workload Identity Federation (WIF) lets it do so with short-lived OpenID Connect (OIDC) tokens issued by an identity provider (IdP) that you already run. That provider can be AWS IAM, Google Cloud, or any issuer that complies with the OIDC standard. No static secret is involved, so nothing long-lived has to be minted, kept in CI, rotated, or protected from leaking.

Authentication is an exchange. The workload hands over a JSON Web Token (JWT) that its identity provider signed. Anthropic checks the JWT against trust rules that you set up in the Claude Console, then replies with a short-lived Anthropic access token tied to a service account in your organization.

Those trust rules rest on three resources, and all three must be configured in the Console before a workload can federate:

| Resource | ID format | Role |
|---|---|---|
| Service account | `svac_...` | The identity the token acts as |
| Federation issuer | `fdis_...` | The registered OIDC provider |
| Federation rule | `fdrl_...` | The binding from issuer to service account |

Read together, they say: "tokens signed by issuer X, with claims that look like Y, may act as service account Z."

The service account is a named, non-human identity that lives at the organization level. It is the principal behind either a federated token or a service account key. It differs from a human user in having no email, no password, and no Console login.

The federation rule holds the decision logic. It lists the match conditions that an incoming JWT has to meet, names the target service account that a matching JWT maps to, and fixes the OAuth scope and lifetime of the token that Anthropic mints.